**Q: How does code ownership work at Spotify, and did it have any effect on testing?**

Spotify divides its code base into many thousands of components, and each is owned by a particular team that is fully responsible for it. Niklas Gustavsson, Chief Architect and VP of Engineering, said the owning team probably designed the component originally and implemented it, and the team operates it.

That model did affect testing. Before Spotify invested in fleet management, its infrastructure for automated changes across repositories, the owning team was in the loop for every change merged to its code. Gustavsson said this meant that in some cases Spotify "could be a bit sloppy on test automation," because the team could always check every pull request if it needed to.